**The 100-group cap on `usage_report` and `cost_report`**

`usage_report` and `cost_report`, legacy endpoints of the Claude Enterprise Analytics API, return time buckets that each hold at most their top 100 groups. Anything ranked lower in a bucket is not returned. The Usage and Cost Analytics API (beta), served at `/v1/organizations/analytics/usage` and `/v1/organizations/analytics/cost`, returns rows for every combination that has data, so it suits an organization that needs each group in each bucket.